**Making sure every reply comes from a model you chose**

In self-hosted Claude Managed Agents on the Claude API, a reply can come from a model that Anthropic selected after a safety classifier declined the request. That model may be weaker than yours, and events stay silent about it. The clue is a different model ID on the retrieved session when the substitute produced the most recent reply. Limiting the server to agent-named models has a cost, as declined requests become refusals that end the turn. The switch is `inference.model_fallback`: give it `false` and apply the change, on the `anthropic` provider only.